A developer accounting for context usage on Claude Opus 5.6 has to include a few words that they didn't send and aren't billed for. These words occupy part of the context window and are counted against any task budget. They belong to the writing-speed note, the short text that the API adds to the system prompt to tell the model about how quickly it writes. Users may occasionally see traces of it, since Claude Opus 5.6 might quote the note or remark on its speed.